A file that the assistant created through tool use has its own paths in Anthropic's Compliance API, keyed by `claude_gen_file_id`. The binary content of such a file is fetched from the path ending in `/content`, an operation named Download a Claude-generated file:

```http
GET /v1/compliance/apps/chats/generated-files/{claude_gen_file_id}/content
```

Dropping that last segment yields the file's metadata, through Get Claude-generated file metadata:

```http
GET /v1/compliance/apps/chats/generated-files/{claude_gen_file_id}
```